**Which hosts and paths will the Claude Tag API reject on a credential?**

*My request with `https://api.example.com:443` was refused, and I'd like to know the full list before I keep guessing.*

That entry fails because a host can't include a scheme or port; use `api.example.com`. The Claude Tag API (beta, Claude Enterprise only) refuses these `allowed_hosts` entries on a Bundle credential:

- An IP address, a name without a dot, a host with a scheme or port, or `*` alone
- A `*.` wildcard spanning unrelated owners, such as `*.com` or `*.github.io`
- A host that no credential can reach, for example one of Anthropic's own
- A host or wildcard overlapping a block entry for port 443 in any of your Bundles, even a block covering only some methods or paths

In `path_prefixes`, it refuses `/` alone and any prefix that doesn't begin with `/`.